Suppose a Python project needs streaming on the Messages API. Claude pulls in the Python, Messages API and streaming documentation, and leaves material for other languages, for Claude Managed Agents (beta) and for unrelated tasks such as batches unloaded. Selecting by language, surface and task in this way conserves context. The technique is called progressive disclosure, and it is how Anthropic's `claude-api` skill delivers its reference material.